**Q: My agent is so wordy! It even writes little notes between tool calls. Is that costing me time, and what do I do about it?**

It probably is, since output is usually where the time goes on the Claude API. Several changes leave less output to wait for. Ask for a short output shape in the prompt, or use structured outputs. Lower the effort setting, either overall or only on routine turns. For those notes between tool calls, ask for no commentary. Lower effort trades some accuracy for speed, so rerun an eval on your own tasks after changing it and confirm that quality still meets the minimum you set.